Teammates in a Claude Code agent team are independent Claude Code instances coordinated by a lead session, and two of them editing the same file leads to overwrites. The way to avoid file conflicts is to break up the work so that each teammate owns a different set of files. Agent teams are experimental and disabled by default.